How many sample captions does a prompt need? The developer of a museum's collection website has written just one, for a bronze lamp, and wants Claude Opus 5.6 to caption hundreds of other objects in the same voice through the Claude API.

In few-shot prompting, meaning a prompt that includes examples of the desired output, 3–5 examples give the best results with current Claude models, including Claude 4.6 and later models and Claude Haiku 4.5. The developer need not write them all alone, because Claude can generate additional examples from an initial set. Claude can also be asked to evaluate examples for relevance and diversity:

```text
Here is my sample caption. Generate four more in the same style for different kinds of objects. Then evaluate all five for relevance to a museum catalog and for diversity.
```